**One finding lists a fix and another doesn't. Is something broken?**

*Looking at risk detection results in self-hosted Claude Managed Agents, and the entries aren't consistent.*

A missing fix isn't a fault in itself. Most findings come with a recommended fix and a link to the page where you make it, but some don't.

A finding is one risky act within a session, not a verdict on the whole session. What it carries is a type of risk, such as **Followed a prompt injection**, along with excerpts from the transcript. When no fix is recommended, read those excerpts and the risk type to decide what to change.